**Q: What is `--ablation` for in Claude Code plugin evals, and what values does it take?**

`--ablation <mode>` is the `claude plugin eval` option for scoring against the no-plugin baseline. The baseline is the set of runs in which Claude Code attempts an eval case without the target plugin loaded, so that the report can show what difference the plugin makes. The option accepts two modes, `none` and `with-without`.

There is no single global default. If you leave the flag off, the mode is decided per case. To name a mode explicitly, pass it on the command line:

```bash
claude plugin eval --ablation with-without
```

The `claude plugin eval` command requires Claude Code v2.1.269 or later.